**PATH for the Claude Code VS Code extension on Windows**

The PATH entry for `claude` has to be a user or system environment variable for the Claude Code VS Code extension to find the executable on Windows. A PATH edit placed only in the PowerShell profile never reaches the extension, since the extension doesn't run that profile. VS Code also needs a restart after the change: the extension checks the PATH that VS Code captured at startup.